**Research tool advice in the regulatory-legal cold-start interview**

The cold-start-interview skill for the regulatory-legal plugin in Anthropic's claude-for-legal repository has Claude tell users to connect a research tool before their first digest or gap check. The scripted explanation reads: "Without one, I'll flag every citation as unverified — with one, I verify them against a current database." The way to connect depends on the product. Cowork users go to Settings → Connectors, while Claude Code users authorize when a skill prompts them.